`events.send`, under `client.beta.sessions` in the Claude Managed Agents TypeScript SDK, accepts the session ID first and an object of the form `{ events: [...] }` second. The `events` property is an array even when it holds one item, such as a lone tool confirmation or a lone custom tool result. This example approves one paused call, where `event` is the tool call event received from the stream:

```typescript
await client.beta.sessions.events.send(session.id, {
  events: [
    { type: "user.tool_confirmation", tool_use_id: event.id, result: "allow" },
  ],
});
```